A Claude Code self-hosted runner, the process running cloud sessions on your machines in the Team and Enterprise public beta, doesn't always succeed when it tries to release a session. From Claude Code v2.1.341, two Prometheus series track this. If a session is waiting at a permission prompt, the time elapsed since the first release call that was declined or failed appears, labeled by `session_id` and `client_platform`, in `claude_code_self_hosted_runner_session_release_refused_seconds`. Release attempts are tallied under an `outcome` label of `released`, `declined` or `failed` in `claude_code_self_hosted_runner_release_calls_total`.